Upgrading a seat from Standard to Premium on a Claude Team plan purchased directly on the web is billed like any other mid-cycle seat change. The organization is invoiced right away rather than at renewal. The charge is the prorated price difference between the two seat types, calculated for the rest of the current billing cycle, and it arrives on a seat change invoice.